Claude reviews the quality of program data before it visualizes it. When a user uploads a spreadsheet of program statistics in the Claude app and asks for charts or dashboards, Claude identifies three kinds of problems: missing values, inconsistent formats and outliers. It then suggests fixes for what it found, and this happens ahead of creating the visualizations.